Sana, a solutions architect at an energy utility, is writing an inventory of what an AI agent could call once her team connects Claude to its data catalog. She has already noted the tools for lineage, SQL, glossaries, proposals and metadata editing, and she needs the rest of the list. The DataHub plugin in the Claude marketplace is built around DataHub's MCP server, and its listing names five further tools:

```
get_entities
list_schema_fields
grep_documents
get_me
note_metadata_observation
```

These five sit alongside tools such as get_lineage, draft_sql_for_tables, create_glossary_term, list_pending_proposals and add_tags. DataHub's listing shows 24 tools in all, so Sana's inventory for the DataHub plugin is complete once get_entities, list_schema_fields, grep_documents, get_me and note_metadata_observation are on it.